`data.id` is a deprecated field in Claude Managed Agents webhook payloads. It appears in the `data` object of a session event next to `session_id`, but handlers should fetch the resource with the ID field named for that resource. For a session, that field is `data.session_id`. In the Anthropic Python SDK, with `event` returned by `client.beta.webhooks.unwrap()`:

```python
data = event.data
session = client.beta.sessions.retrieve(data.session_id)  # not data.id
```

The deprecation applies to `data.id`, which is a different field from the top-level event `id`.